**I just want to dump every incoming Zoom frame to disk unprocessed so I can look at it later. What's the simplest way?**

Append the three planes of each frame to one binary file. The Zoom plugin's Windows raw video capture guide opens `output.yuv` with `std::ios::binary | std::ios::app`. For each `YUVRawDataI420` frame, the Meeting SDK's raw frame type, it writes the Y (brightness) buffer of `width * height` bytes, then the U and V (color) buffers of `ySize / 4` bytes each:

```cpp
void SaveToRawYUVFile(YUVRawDataI420* data) {
    std::ofstream file("output.yuv", std::ios::binary | std::ios::app);

    size_t ySize = data->GetStreamWidth() * data->GetStreamHeight();
    size_t uvSize = ySize / 4;

    file.write(data->GetYBuffer(), ySize);
    file.write(data->GetUBuffer(), uvSize);
    file.write(data->GetVBuffer(), uvSize);

    file.close();
}
```